**Q: There's a short gap between starting the restored servers and re-pausing agents on self-hosted Claude Managed Agents. Can an agent actually do anything in those few minutes?**

Yes, it can. Unfinished turns can restart as soon as the servers start, and their model calls and MCP calls come with them. Keeping sandboxes stopped doesn't prevent this.

The practical risk is a credential stored in a vault, which a resumed turn could use before you pause the agent again. If the agent must not use that credential even for a few minutes, revoke it before you restore the backup, and do it at the service that issued the credential.